When picking a way to use Claude on AWS, one deciding question is who runs the service. If AWS should manage the infrastructure, the match is Claude in Amazon Bedrock on the `bedrock-mantle` endpoint. If the team prefers a service operated by Anthropic and billed through AWS Marketplace, the alternative to look at is Claude Platform on AWS.